**Finding a Claude plugin for Solana development**

A developer who wants to build on the Solana blockchain can find a plugin for that purpose in the Claude plugin marketplace. That plugin is called Helius, and it is presented as a way to build on Solana with Helius. The marketplace page for it sits at the address claude.com/marketplace/plugins/helius.